**Q: I ran `ant profile activate default`, so that settles which Claude credential gets sent, right? Requests still seem to go out as somebody else.**

Activating a profile doesn't settle it. If your shell still has `ANTHROPIC_API_KEY` or `ANTHROPIC_AUTH_TOKEN` set, that variable takes precedence over the `ant` CLI's active profile, and API requests use the variable's credential. The same goes for a profile named by `ANTHROPIC_PROFILE`. `ant` tells you when this happens by printing a note on stderr, so check there if you only capture stdout.

To get the active profile back, remove the leftover variables from that shell and check the `(active)` rows:

```bash
unset ANTHROPIC_API_KEY ANTHROPIC_AUTH_TOKEN
ant auth status
```